A florist wants her Claude Managed Agents deployment to start every session with a photo of the shop's display window attached to the opening instructions. Her nephew, who keeps the setup in Terraform, needs to know how a picture gets into that first message.

He is using the `anthropic_beta_deployment` resource of the Anthropic Terraform provider, which is in public beta. A deployment binds an agent to an environment, credentials, initial events and an optional schedule. Initial events are sent to each session immediately after it is created. One kind is a user message, and its content can include an image block at `initial_events.user_message.content.image`.

That block has an optional `source` attribute that says where the image data comes from. It offers three forms: `base64` for encoded image data, `file` for a previously uploaded file, and `url` for an address to fetch.